The Message Batches API on Claude Platform can put several different questions to one PDF. The developer base64-encodes the file a single time, then includes that string in a `document` block in every batch entry. Each entry gets a `custom_id` of its own and a separate text prompt. This Python SDK example builds two entries from one `pdf_data` value.

```python
import base64
import anthropic

with open("document.pdf", "rb") as f:
    pdf_data = base64.standard_b64encode(f.read()).decode("utf-8")

questions = {
    "my-first-request": "What are the key findings in this document?",
    "my-second-request": "Extract 5 key insights from this document.",
}

client = anthropic.Anthropic()
message_batch = client.messages.batches.create(
    requests=[
        {
            "custom_id": custom_id,
            "params": {
                "model": "claude-opus-5-6",
                "max_tokens": 1024,
                "messages": [
                    {
                        "role": "user",
                        "content": [
                            {
                                "type": "document",
                                "source": {
                                    "type": "base64",
                                    "media_type": "application/pdf",
                                    "data": pdf_data,
                                },
                            },
                            {"type": "text", "text": question},
                        ],
                    }
                ],
            },
        }
        for custom_id, question in questions.items()
    ]
)
```